**No access, Can view, Can manage**

No access, Can view, and Can manage are the levels offered for admin settings when configuring permissions for a custom role on a Claude Enterprise plan. They are chosen per setting on the Permissions tab of the role editor. No access hides the area from the member's organization settings, and Can view gives read-only access. Analytics is an exception: it has no "Can manage" level, and its "Can view" isn't read-only.